**Q: What should a review agent running from cron actually output? Mine writes a nice prose report, and my monitoring can't tell whether it passed or crashed.**

An unattended review reports to a program, so give it exit codes and fixed lines that a scheduler can grep. The Claude Cookbook's scheduled repository reviewer (Claude Agent SDK, Python) uses three signals. A verdict line answers for the repository, a completion line prints only after a successful run, and a non-zero exit marks every failure. A successful resumed run that raised issues includes these lines:

```
VERDICT: concerns
REVIEW-RUN-COMPLETE: resumed
```

The other forms are `VERDICT: ok` and `REVIEW-RUN-COMPLETE: cold`. A failed run never prints a verdict. Anchor your greps at the start of the line.